The Claude Opus 5 series has three current models, each with an alias that serves as its recommended model ID in the Claude API. `claude-opus-5-6` identifies Claude Opus 5.6, `claude-opus-5-5` identifies Claude Opus 5.5, and `claude-opus-5` identifies Claude Opus 5. Every one is Active, provides a 1M-token context window and allows up to 128K output tokens.